**Building a runner image for ARM or Alpine**

Your node architecture and base image decide which `claude` binary belongs in a runner image for Claude Code self-hosted environments (public beta, Team and Enterprise plans). Whichever you pick comes from the standard release location, so verification against the release's signed manifest is possible. The choice is made in the platform part of `https://downloads.claude.ai/claude-code-releases/${CLAUDE_CODE_VERSION}/linux-x64/claude`. ARM nodes take `linux-arm64` in place of `linux-x64`. Alpine and other musl-based images take `linux-x64-musl` or `linux-arm64-musl`, and they require additional packages as well.